`find-tags` is one of six skills in the Timebase Historian plugin listed in the Claude marketplace. It finds datasets and tags in the Timebase Historian, a time series historian, and says what they hold. The listing names what it can report: which datasets exist, which tags are in a given dataset, what a tag measures, the tag's units and its latest value.